A DevOps engineer's team reorganized its folders and renamed its test scripts last quarter. Nobody touched the notes that Claude Code reads, and he wants to know what kinds of decay to look for.

The claude-md-improver skill, from the CLAUDE.md Management plugin in anthropics/claude-plugins-official, audits CLAUDE.md files, which give Claude Code its project context. It lists six common issues to flag:

1. **Stale commands**: build commands that no longer work
2. **Missing dependencies**: required tools not mentioned
3. **Outdated architecture**: file structure that has changed
4. **Missing environment setup**: required env vars or config
5. **Broken test commands**: test scripts that have changed
6. **Undocumented gotchas**: non-obvious patterns not captured

His folder reorganization falls under outdated architecture, and the renamed scripts fall under broken test commands. The skill's quality report lists specific problems for each file under an "Issues" heading.